**Is it a bug when Claude's reply contains a click, some typing and a screenshot request all bundled together? I expected one desktop step per response.**

No, that is normal for the computer use toolset (`computer_toolset_20260801`) on the Claude API. A model that supports the toolset, such as `claude-opus-5-6`, can plan a short run of desktop actions and return all of them in a single response. The name for this is a batch action.

The response has the same shape as parallel tool use: several `tool_use` blocks sit in one assistant message. The handling differs in one way. Your application executes the blocks of a computer use batch one at a time, in order, and never concurrently. In your case that means click, then type, then capture the screenshot.